Before she lets an assistant make charts for the annual report, Ingrid, an editor at a trade association, asks one thing. Who decides when a chart is finished and goes public? She wants to check the labels and the look herself, as she always has.

The listing for the Flourish Connector, the Claude plugin that builds charts in a user's Flourish account, addresses this directly: "You stay in control of the final polish and publishing in Flourish." The connector's work, as the listing describes it, runs from choosing a template and preparing the data to creating the visualization and handing over an edit link. The last refinements and the act of publishing happen in Flourish and belong to the user. Ingrid can follow the edit link, adjust the chart there, and publish it when she is satisfied.